Update Google-Managed Data Controls, in the beta Claude API, can turn on a user profile's customer-managed encryption key control (`cmek`) and set the US key in one call. This curl request enables the control for Claude on Google Cloud's Agent Platform and assigns the External Key `ekey_01SDCCSbTxrXDpWc1phhtcfK` to region `us`. `$USER_PROFILE_ID` holds the profile's `uprof_...` ID.

```bash
curl https://api.anthropic.com/v1/user_profiles/$USER_PROFILE_ID/providers/google/data_controls \
    -H 'Content-Type: application/json' \
    -H 'anthropic-version: 2026-10-21' \
    -H 'anthropic-beta: user-profiles-2026-09-04,google-managed-data-controls-2026-09-01' \
    -H "Authorization: Bearer $ANTHROPIC_API_KEY" \
    -d '{
          "cmek": {
            "type": "enabled",
            "external_key_ids": {
              "us": "ekey_01SDCCSbTxrXDpWc1phhtcfK"
            }
          }
        }'
```